**Skipping a project's extensions in a Claude Code `-p` run**

To run `claude -p` in an unfamiliar repository without its subagents, custom commands, skills, hooks or the servers from `.mcp.json`, a single flag covers all five. Know its limits first: settings-file helpers like `awsAuthRefresh` and the `env` block supplied by the project remain in effect, while `apiKeyHelper` is taken from `--settings` and nowhere else. The Claude Code flag that behaves this way is `--bare`.